A teacher-preparation lecturer is assembling a reading list and needs the rights holder, the license and the intellectual origins of an AI course before she lists it.

For the Claude Academy course "AI Fluency for pK–12 educators," the details are as follows. It is copyright 2026 Anthropic, was created in partnership with Teach For America, and is released under the CC BY-NC-SA 4.0 license. Its base content includes the AI Fluency Framework Practical Summary Document by Rick Dakan of Ringling College of Art and Design and Joseph Feller of University College Cork, along with related working documents and research notes. Anthropic provided technical and practical content, and the knowledge about AI in pK–12 education came from Teach For America. She can record the license under that exact name and credit Dakan and Feller for the framework document.